# Review of a rollout plan: distributing skills to Claude and Claude Code users

An owner of a Claude Enterprise organization drafted a plan for rolling out skills. A colleague left these comments.

**Draft: "Send the skill file to all staff and ask each person to upload it."**
That step is unnecessary. A skill added through organization settings appears for everyone under **Customize > Skills**, so nobody needs a personal upload. Go to **Organization settings > Plugins & skills**, click "Add," and choose "Upload a skill." All users have it immediately.

**Draft: "Zip the supporting files."**
The .zip has to contain a SKILL.md file. The alternative is "Create a skill," where the owner enters a name and description and clicks "Create."

**Draft: "Provisioned skills won't reach the developers in Claude Code."**
They will. Provisioned skills load in Claude Code for users signed in with their Claude account. If skills should not sync to Claude Code, set `syncClaudeAiSkills` to `false` in Claude Code managed settings.

**Draft: "Redo the Cowork group targeting for chat."**
Drop this item. Group targeting means assigning a plugin that bundles skills to a group, which Enterprise plans support, and whatever is set up for Claude Cowork carries over to chat with no further steps. Those group skills appear in chat on the web, in the "Chat" tab of Claude Desktop, in Cowork, and in Claude Code in the terminal for users who sign in with their Claude account.